**Q: I've reviewed plenty of protocols where safety reporting was thin. As I read it, Anthropic's clinical-trial-protocol skill checks for a fixed number of safety and statistics subsections. Have I got that right?**

Yes. The Step 4 quality checks in the clinical-trial-protocol skill, from the healthcare plugin in the anthropics/healthcare repository, set exact counts that Claude is told to verify before finalizing. Section 8 must contain all 9 adverse event/serious adverse event (AE/SAE) subsections, numbered 8.3.1-8.3.9. Section 9 must contain all 10 statistical subsections, numbered 9.4.1-9.4.10. The checklist writes "ALL" in capitals for both items.